Claude Platform on AWS customers can deploy agents at scale with Claude Managed Agents, according to Anthropic's announcement of May 11, 2026. From that date they could also build with tools such as code execution, skills and the advisor strategy. Anthropic gave these as examples followed by "and more," since the Claude Platform on AWS carries the full set of Claude Platform features.